**Why `ANTHROPIC_API_KEY` is missing inside a project's MCP helper**

A script that authenticates an MCP server may find `ANTHROPIC_API_KEY` unset even though your shell has it. Claude Code withholds credential environment variables from commands that arrive through a repository or a plugin, since someone else authored them. Affected declarations are a project's `.mcp.json`, a plugin, and a server defined inline in an agent file from the project or from a directory added with `--add-dir`. The command being restricted is the server's `headersHelper`, which generates request headers at connection time.